**Q: We're evaluating a model gateway that rejects streamed calls. Will self-hosted Claude Managed Agents still get some turns through it with streaming left on?**

None will complete. As long as streaming is on, a gateway that refuses streamed calls makes every turn fail, however short the reply would have been.

Try first to make the gateway accept streamed calls. Turning streaming off is the fallback when that can't be done, and it takes three steps in order: match the read timeouts of the gateway and its proxies to `limits.model_call_timeout` (20 minutes by default), move to the `gateway` provider if you use another one after removing settings that it doesn't accept (otherwise the server won't start), and then set `inference.gateway.streaming` to `false` and apply the change.